**Code review: a Python stream handler for Claude API tool arguments**

The change under review enables fine-grained tool calling by setting `eager_input_streaming` to `True` on the `save_article_schema` tool definition, and adds this loop over the streamed response:

```python
for chunk in stream:
    if chunk.type == "input_json":
        print(chunk.partial_json)
        parsed_args = json.loads(chunk.snapshot)
```

**Event handling: correct.** The handler previously dealt only with ContentBlockDelta events, which carry regular generated text. Tool arguments need InputJsonEvent handling as well, and testing `chunk.type == "input_json"` is the way to find those events.

**Property choice: correct.** Printing `partial_json` shows just the latest piece of the arguments. Reading `snapshot` gives the JSON accumulated from all chunks so far, which is the right thing to use when the code wants the arguments as they currently stand.

**Motivation: reasonable.** The author wants `word_count`, which sits inside the top-level `meta` object, as early as possible. Default streaming would withhold it until all of `meta` was complete. With fine-grained tool calling it might arrive much sooner.

**Unguarded parse: must fix.** Fine-grained tool calling disables the Anthropic API's JSON validation, so the stream might contain invalid JSON, for example `"word_count": undefined` in place of a number. The call to `json.loads` would raise `json.JSONDecodeError`, and nothing here catches it. Requested revision:

```python
for chunk in stream:
    if chunk.type == "input_json":
        print(chunk.partial_json)
        try:
            parsed_args = json.loads(chunk.snapshot)
        except json.JSONDecodeError:
            print("Received invalid JSON, continuing...")
```